**How fresh the information is**

Nadia, a policy analyst at a think tank, is drafting a brief that cites both individual foundations and recent sector news. Her editor asks where the information comes from and how often it changes.

She gathered it through the Candid connector, a beta integration available on all paid Claude plans, and the answer has two parts. Organization data, the records on nonprofits and foundations, is updated regularly from three sources: IRS filings, official registrations, and direct input. Candid's knowledge base and news feed are updated continuously. The knowledge base holds research reports, training materials, blog posts, and curated daily news.

Nadia can therefore tell her editor that the organization details follow regular updates, while the articles and news behind her trend section come from continuously updated material.